Clawifi, a Claude marketplace plugin by ReARC Labs Inc., is described in its listing as an "Agent-native internet gateway". The listing names six operations on web content: search, fetch, scrape, crawl, map and extract. All six are said to run through the hosted Clawifi API, which shares its name with the plugin.